**Troubleshooting: CMEK setup through the Admin API on Claude Platform**

Use these checks when adding a customer-managed encryption key (CMEK) with the Admin API doesn't go as expected.

**Are you on the right setup path?** The three-call sequence of creating an external key, validating it, and attaching it to a workspace applies to Claude Platform. If you use Claude Enterprise, Claude Platform on AWS, or Claude Models on Google Cloud (Anthropic managed), switch to the CMEK steps for that product.

**Is the organization ready?** Confirm that CMEK is turned on for it, that the Compliance API is on, and that it has Anthropic's approval for Access Transparency. All three are prerequisites.

**Which credential is being sent?** These calls need an access token with the `org:admin` scope, read from `ANTHROPIC_AUTH_TOKEN`. Setting that variable is not enough when `ANTHROPIC_API_KEY` is also present: with both set, the SDK and the `ant` CLI send the API key. Remove it from the shell:

```bash
export ANTHROPIC_AUTH_TOKEN="<access-token>"
unset ANTHROPIC_API_KEY
```

**Did validation report a failure?** Validating an external key through the API is what the **Verify** action does in the Claude Console, just as creating one is what **Add key** does. In Python, print both fields of the result:

```python
client = anthropic.Anthropic()

validation = client.organization.external_keys.validate("ekey_<id>")
print(f"status: {validation.status}")
print(f"error: {validation.error}")
```

Pass the external key ID, which starts with `ekey_` and came back as `id` from the create call. If `status` reads `failure`, the `error` field gives the reason.